**Policy, wage/hour and handbook skills in `employment-legal`**

The `employment-legal` plugin in Anthropic's anthropics/claude-for-legal repository includes these skills:

```
/employment-legal:policy-drafting [topic]
/employment-legal:wage-hour-qa [question]
```

The first drafts a policy with state supplements where needed. The second answers wage/hour or general employment questions with jurisdiction awareness. A further skill, handbook-updates, diffs proposed changes against the current handbook and flags the impact on state supplements.